**I've heard NumbersGame MCP can apply credits and turn a PO into a bill. Which tools actually do that?**

Three tools in its Claude marketplace listing cover those jobs. For applying credits, NumbersGame MCP lists two separate tools, `apply_credit_memo` and `apply_vendor_credit`. For turning a purchase order (PO) into a bill, it lists `convert_purchase_order_to_bill`. These match the listing's description of what NumbersGame MCP can write back to QuickBooks Online and Xero from Claude, where it says that you can "apply credits, convert a purchase order to a bill". Creating a credit memo in the first place is a different tool, `create_credit_memo`.